**We run Claude Code's self-hosted runner against a big repository, and the work is all in one subfolder. Can Claude begin there? I'm worried that would change which hooks and settings get picked up.**

Use the `--start-dir` option, or its environment variable equivalent, `SELF_HOSTED_RUNNER_START_DIR`. Claude Code 2.1.330 added it to the self-hosted runner on November 20, 2026. It has Claude start its work in a folder of a repository.

Your concern about configuration is covered: settings and hooks load just as they would without the option. What `--start-dir` moves is the place where Claude begins working, so pointing it at your subfolder leaves the loading of settings and hooks unchanged.